**Five mistaken beliefs about Managed Agents outcomes**

Claude Managed Agents (beta) lets a client state what "done" means for a task. The agent then iterates while a grader checks each attempt against a rubric. This arrangement is called an outcome, and several natural assumptions about it are wrong.

**"The rubric is part of the session's configuration."** It is not. `sessions.create()` has no place for `outcome`, `rubric` or `description` as parameters. An outcome always arrives as a `user.define_outcome` event, even when that event is passed in the `initial_events` array at creation.

**"A long task needs occasional prodding."** The agent already knows to work until the outcome reaches a terminal result. Leave out "keep going" messages.

**"Several outcomes can be queued up front."** A session holds one active outcome. The next `user.define_outcome` goes out only after the current one's terminal `span.outcome_evaluation_end` (`satisfied`, `max_iterations_reached`, `failed` or `interrupted`). Sending it while the session waits on the client (`stop_reason: requires_action`) or sits paused at its budget (`budget_reached`) produces a 400.

**"A finished outcome means a finished session."** The session outlives it. The client can ask a follow-up question in ordinary conversation or define another outcome, and history is retained across the chain. A second outcome such as "write a summary of the analysis" therefore runs in a session that still holds the first one's history.

**"An interrupt always stops the outcome."** Usually `user.interrupt` marks it `interrupted`. At the session budget pause the event is accepted without error and then ignored, so the outcome remains active.